**`index` is local to one response**

`index` in stream events identifies a block within a single response, not within the whole turn. Under Resumable Messages, a Claude API beta, each response starts at `index` 0, so a block that paused at `index` 1 can return at `index` 0 after resuming. The client builds each response's blocks separately and uses every delta for that. Display follows a different rule: a delta with `"replayed": true` is skipped if that output was already shown.